**Could a single Claude model be counted against two rate limit groups at once? If so, my lookup has to return a list.**

A single match is enough. Whatever model string you pass to the Messages API appears in exactly one `model_group` entry of the Rate Limits API. Search each entry's `models` list for the string, and the entry that contains it is the group whose limits that model uses. With the Python SDK and an Admin API key in `ANTHROPIC_API_KEY`:

```python
import anthropic

client = anthropic.Anthropic()
target = "claude-opus-4-7"

for entry in client.organization.rate_limits.list(group_type="model_group"):
    if entry.models and target in entry.models:
        for limit in entry.limits:
            print(f"{limit.type}: {limit.value}")
        break
```

The reverse mapping is one-to-many: a group can cover several models, as the Claude Opus 5.5 group does with `claude-opus-5-5` and `claude-opus-5-6`.